A bike-share operator runs a Claude Enterprise MCP tunnel to its fleet dashboard on Docker Compose. The first machine is configured correctly, but a second one, added later, has a typo in its domain. The developer is about to delete `data/tunnel-domain` and start over.

He can skip that. When the tunnel's setup component issues the server certificate and only an added host has the wrong domain or ID, you neither remove the stored domain nor rerun setup. On that host alone, he corrects `.env`. If the ID is new, he also stores a connect token there. Finally he copies the first host's certificate to that host only, and the copy procedure applies the change.

For a research preview tunnel, identified in claude.ai by a **Beta** badge, **Beta token** or absent **Connect tokens** section, this holds only on release 3.0.0 or later.